An airline's crew-rostering assistant runs on Claude Platform on AWS, with workspaces in two AWS Regions. Its infrastructure engineer drafts one request that names workspaces from both Regions, hoping to forward all their Claude traces in a single step.

A single request can't include both. On Claude Platform on AWS, Admin API requests for telemetry destinations (the settings that tell Claude where to send OpenTelemetry spans) are signed with AWS credentials and go to `https://aws-external-anthropic.{region}.api.aws`. Each request can include only the workspaces of your AWS account in the Region that the request goes to, so the engineer lists only that Region's workspaces.

Permissions come from AWS too. The IAM policy determines who can manage destinations and who can add a workspace to a destination or remove one. The Console on Claude Platform on AWS has no Workspace Admin role.